Two game programmers share a review page for code changes. Yuki works in a bright studio and prefers a pale background, while her collaborator codes at night and wants a dark one.

The playground skill's diff review template, from the playground plugin in the GitHub repository anthropics/claude-plugins-official, calls for supporting both light and dark modes and gives colors for each. Light mode uses body background #f6f8fa with text #1f2328, and file cards of #ffffff with border #d0d7de. Dark mode uses body background #0d1117 with text #c9d1d9, and file cards of #161b22 with border #30363d.

```css
/* Light mode */
body { background: #f6f8fa; color: #1f2328; }
.file-card { background: #ffffff; border: 1px solid #d0d7de; }

/* Dark mode */
body { background: #0d1117; color: #c9d1d9; }
.file-card { background: #161b22; border: 1px solid #30363d; }
```

The template's theme CSS also sets separate addition and deletion line backgrounds for each mode.